**Bookmarks and the "✻ Claude Code" status bar item in VS Code**

Bookmarks arrived in the Claude Code VS Code extension with version 2.1.286 on September 30, 2026. The feature saves Claude's responses and keeps them in view in a side panel called Bookmarks. In the same release, the "✻ Claude Code" status bar item was changed to appear in every window, which made it possible to open Claude with no file open.